# Code review: a wildcard in a TypeScript Agent SDK `skills` list

**The change under review** uses the Claude Agent SDK for TypeScript. The `skills` option decides which skills (`SKILL.md` files discovered on disk) Claude may invoke.

```typescript
import { query } from "@anthropic-ai/claude-agent-sdk";

for await (const message of query({
  prompt: "Check this project for security issues",
  options: {
    settingSources: ["user", "project"],
    skills: ["docs:*"]
  }
})) {
  console.log(message);
}
```

**Blocking comment.** The entry `docs:*` is a wildcard, and the list takes exact skill names only. A `:*` suffix is refused, and so is a bare `*`. On TypeScript Agent SDK 0.3.221 and later, this code throws an `Error` that states the broken rule:

```text
Invalid skill name "docs:*": wildcard-suffix names are not allowed; list each skill by its exact name.
```

**When it fails.** `query()` rejects the list before it starts the Claude Code process, so the failure arrives ahead of any work on the prompt.

**Why the author may not have seen it.** Releases before TypeScript Agent SDK 0.3.221 didn't run this check, and neither did Python Agent SDK releases before 0.2.129. The absence of an error on an older version doesn't show that the entry is a valid name.

**Requested fix.** Pick the form that matches the intent. To allow particular skills, write each exact name:

```typescript
const options = {
  settingSources: ["user", "project"],
  skills: ["pdf", "docx"]
};
```

To let Claude invoke every discovered skill, pass `"all"` as the value of the option, in place of the list:

```typescript
const options = {
  settingSources: ["user", "project"],
  skills: "all"
};
```